**Pairing session notes: tuning a log-investigation agent on Claude Sonnet 5.6**

Dana and Ravi maintain an agent on the Claude Messages API that searches build logs through tools. It uses interleaved thinking, which is reasoning between one tool call and the next.

**Ravi:** Several responses go from a search result straight to another search, with no thinking. Is something broken?

**Dana:** Not necessarily. With interleaved thinking, on Claude Sonnet 5.6 as on the other models that support it, Claude often skips thinking when the following call is obvious. If it hurries past results that deserve attention, we have two remedies: turn effort up, or say what we want in the system prompt.

**Ravi:** What would the prompt say?

**Dana:** One sentence, which reads: "After each tool result, reflect on what it shows and plan your next step before you act."

**Ravi:** If it thinks more, `max_tokens` will still cap the investigation, right?

**Dana:** That parameter counts per request. Our loop sends a new request after every tool result, so the total for the loop isn't bounded by it. To give Claude a target that covers the turn, we would use a task budget.

**Ravi:** Then I could clear the older thinking blocks as the loop goes on.

**Dana:** Consider the cache first. Interleaving places more thinking blocks among the tool results, and removing or clearing one invalidates more of the cache. When we return a result, we send the previous response back whole, with its thinking blocks.

*Actions:* add the reflection sentence to the system prompt, evaluate a task budget, and leave thinking blocks in place.